**Q: I'm new to the anthropics/commerce-agents code, and there's a file called `enrichment.py` in the shopping agent whose name doesn't tell me much. What does it do?**

`enrichment.py` is a module of the `shopping_agent` package, found in `shopping-agent/core` of Anthropic's commerce-agents repository, and it covers two things. It joins the built-in components to session records. It also handles partial payloads while streaming.

A related module is `tools/presentation.py`, which holds the payload schemas for the built-in presentation tools. A business deploying the shopping agent, the customer-facing agent that it embeds in its app, uses `enrichment.py` as is. The deployment's own work is implementing `StorefrontBackend` and constructing a `ShoppingAgentConfig`.